**My incident-close script resets the responder's Claude Enterprise spend cap. That's the whole cleanup, isn't it?**

Only if the cap was the only thing you changed. When you also added the member to an incident-responders group, one whose custom role grants broader access, that membership has to be undone too. Remove them with:

```
DELETE /v1/organizations/rbac_groups/{rbac_group_id}/members/{user_id}
```

Fill in the ID of the responders group and the member's user ID. Treat this as the second half of a single rollback that runs when your incident system marks the incident closed. One half restores the spend limit through the Spend Limits API, by resetting the recorded value or deleting an override the member didn't have before. The other half takes the member out of the group.